**Phrasebook: turning a Python Admin API call into four other languages**

Examples for the Claude Admin API frequently use Python spelling, such as `client.beta.organization.users.list(limit=10)`. The operations have the same shape in every SDK (releases from August 26, 2026 on), so a few naming rules cover the translation.

**Into TypeScript.** Keyword arguments turn into one options object: `client.beta.organization.users.list({ limit: 10 })`. Sub-resources with more than one word switch from snake_case to camelCase. `api_keys` becomes `apiKeys`, `rate_limits` becomes `rateLimits`, `service_accounts` becomes `serviceAccounts`, and `external_keys` becomes `externalKeys`.

**Into C#.** Every segment of the accessor is PascalCase, and so is the parameter name: `client.Beta.Organization.Users.List(new() { Limit = 10 })`. With the resulting page in a variable called `page`, the loop `await foreach (var u in page.Paginate())` visits members on all pages.

**Into Java.** Segments become method calls, and parameters come from a builder found under `com.anthropic.models.beta.organization.*`:

```java
var params = UserListParams.builder().limit(10).build();
for (var user : client.beta().organization().users().list(params).autoPager()) { /* ... */ }
```

The `.autoPager()` call at the end makes the `for` loop continue past the first page.

**Into Go.** Accessors are capitalized, as in `client.Beta.Organization.Users`, and calls take a context as the first argument. One verb also changes: Python fetches organization info with `client.beta.organization.retrieve()`, while Go names the method `Get`, giving `client.Beta.Organization.Get(ctx)`.

Credentials need no translation, since the default client in each SDK reads `ANTHROPIC_API_KEY` or `ANTHROPIC_AUTH_TOKEN` automatically. Service accounts are OAuth-only, so `serviceAccounts` and its equivalents need an `org:admin` token.